**When the proxy lives next door**

A small games studio has no spare VM, so its infrastructure engineer runs the self-hosted Agent Proxy (public beta) as a pod in the same Kubernetes cluster as the Claude Code self-hosted runners. He is about to paste the proxy Service's cluster IP into the policy that restricts where runners can connect.

That policy is `claude-runner-egress`, and by default its `egress` section names the proxy with an `ipBlock` and port 8443. For a proxy pod in the same cluster, he replaces the `ipBlock` with a `namespaceSelector` that matches the proxy's namespace:

```yaml
  egress:
    - to:
        - namespaceSelector:
            matchLabels:
              kubernetes.io/metadata.name: agent-proxy
      ports:
        - port: 8443
          protocol: TCP
```

He sets `port` to whichever port the proxy pod listens on, changing 8443 if it differs. The Service's cluster IP doesn't belong in the policy. It goes only in the hosts entry, the `hostAliases` item in the runner's pod template.